**Integration worksheet: what your side must supply**

Use this worksheet when scoping a fork of Claude for commerce. The blueprint is open-source reference code to adapt, with no hosted service or product support behind it.

**A. Who will use it?**
- Customers inside your app need the shopping agent.
- Your operations staff, or sellers on your platform, need the merchant agent.

**B. Which systems sit behind each agent?** Name an owner for every entry.
- Shopping agent: catalog, cart, preferences, order, policy, and fulfillment services, all reached through a single backend interface that you implement. Plan no payment or order-placement method there, because the interface has none.
- Merchant agent: analytics, catalog, inventory, pricing, and campaign systems, reached through an interface of its own.

**C. How does a customer finish buying?** The shopping agent's part ends with a filled cart and a hand-off. Checkout stages a summary, and your app is where the customer confirms it. Stores on a hosted checkout return its URL from the back end for the host to render, keeping the URL away from the model.

**D. Which runtime, and which approval surface follows from it?** Working implementations of both agents exist for all three runtimes below. The merchant agent stages its writes for human approval, and chat messages cannot provide that approval, so each runtime has a mechanism outside the conversation.
- With the Messages API, the operator presses a button in the merchant portal.
- With the Claude Agent SDK, the console shows a confirmation prompt.
- With Claude Managed Agents, the apply tool carries an always-ask permission policy.